**Mid-conversation system message: first choice for the clock**

A mid-conversation system message is a system message sent as a new message partway through a conversation. On Claude Platform it is the preferred way to carry an elapsed-time clock, the note that shows the model how much time a task has used against any limit. The preference is conditional: it applies only where the target model accepts such a message. For a model that does not, the application uses the in-message form and writes the clock at the end of the newest user message.